Priya maintains the volunteer portal of a food bank, where briefings happen over Zoom. A colleague sent her a snippet for marking who joined, but it calls `client.join`, and her page uses the Meeting SDK Web's Client View. She wonders whether the same thing works there.

It does. The marker is a tracking ID, which lets an application identify the users who join meetings from it. The partner-built Zoom plugin in Anthropic's knowledge-work-plugins repository documents both views in its Meeting SDK Web reference. In Client View, `trackingId` is passed to `ZoomMtg.join({...})`, together with the same fields as in Component View: `sdkKey`, `signature`, `meetingNumber` and `userName`.

```javascript
ZoomMtg.join({
  sdkKey: SDK_KEY,
  signature: signature,
  meetingNumber: meetingNumber,
  userName: 'User Name',
  trackingId: 'your-tracking-id-here'
});
```

Priya keeps the options from her colleague's Component View snippet and passes them to `ZoomMtg.join`.